**If I edit the group ID on an existing `anthropic_rbac_group_member`, Terraform just updates the membership in place, right?**

No. In the Anthropic Terraform provider (`anthropics/anthropic`, in public beta), the `rbac_group_id` argument of `anthropic_rbac_group_member` cannot be updated in place. Changing it replaces the resource, which means the existing one is destroyed and a new one is created. The other required argument, `user_id`, follows the same rule. Whether you point the membership at a different RBAC Group or at a different User, the result is a destroy and re-create rather than an edit of the existing resource.